**The `inference_geo` pin in a Managed Agents session**

`inference_geo` is a pin that belongs to an agent's model configuration in Claude Managed Agents (beta). Like the rest of that model configuration, it cannot change mid-session. It can be controlled at two points. One is when the agent is saved, where you set the pin. The other is when a session is created, where a `model` override sets or clears the pin for that single session.